**Q: Resumed a Claude Code session, and every turn dies with `server_tool_use.name: Input should be 'web_search', 'web_fetch'`. Fix?**

Run `claude update`, then resume the session again.

The saved session contains tool content that the Anthropic API doesn't accept, typically because a third-party proxy set through `ANTHROPIC_BASE_URL` translated another provider's tool calls. Before v2.1.246, Claude Code sent that tool use and its result back to the API, so each turn of the resumed session failed with a 400 error such as:

```text
messages.1.content.0.server_tool_use.name: Input should be 'web_search', 'web_fetch', ...
```

From v2.1.246 on, Claude Code removes that content when the session connects directly to the Anthropic API, and the conversation continues without it.